Ingrid maintains a log-search server that her team uses from both Claude Desktop and the terminal. She trimmed its responses to fit a size figure she had noted for the desktop app and assumed the same number applied everywhere.

The two products measure MCP (Model Context Protocol) tool output differently. The threshold of approximately 150,000 characters is specific to claude.ai and Claude Desktop. There, a larger tool result is written to the sandbox filesystem when Claude's code execution sandbox is active, instead of being passed inline.

Claude Code has a separate limit, counted in tokens rather than characters. Its default is 25,000 tokens, and it is configurable through `MAX_MCP_OUTPUT_TOKENS`. Ingrid should size her responses with both figures in mind: roughly 150,000 characters for claude.ai and Claude Desktop, and 25,000 tokens by default for Claude Code.